**The agent stopped and seems to be waiting**

Halfway through a run, the inventory agent that Omar built for his bicycle shop stops making progress. It hasn't failed, and more waiting changes nothing. What he sees is `requires_action`.

In Claude Managed Agents, `requires_action` means that the agent is waiting on the caller, which here is Omar. The troubleshooting list in the launch-your-agent Claude Code skill names the two things it can be waiting for: a tool confirmation or a custom tool result.

The skill's instruction is to read the last events and answer. Omar looks at the most recent events in the session, the run of his agent, to see which of the two is pending. If the agent is waiting for confirmation of a tool call, he responds to that. If it is waiting for the result of a custom tool, he supplies the result.